# Questions and answers on hand-written code in the Anthropic Ruby SDK

The answers reflect CLAUDE.md, the contributor guide in anthropics/anthropic-sdk-ruby.

**How often does middleware run, and what does it get?**
It runs for each attempt, inside the retry loop. The `APIRequest` it receives is immutable, and it gets an `APIResponse` for every status. Middleware asks for a retry with `Errors::RetryableError`.

**What happens when a header is set twice?**
`Util.normalized_headers` keeps the later value by design, which signed headers, a multipart `content-type` and a caller's `authorization` all count on. Only `anthropic-beta` is joined with commas there.

**Where do beta flags originate?**
Three places supply them: the `betas:` param, generator-injected per-endpoint defaults and OAuth. All of the flags must survive. When writing one by hand, a generated `AnthropicBeta::*` constant ages better than a date literal.

**May a helper overwrite the helper-telemetry header?**
No. That header is a set, so the existing merge helper is used to append and de-duplicate.

**Does header casing matter?**
Comparisons inside the SDK are case-insensitive, but `Net::HTTP` re-canonicalizes the casing of names on the wire.

**How should API output be fed into a new request?**
Pass the model itself or a copy of its raw hash. Typed readers raise `ConversionError` on values that failed coercion, so they are a poor base for rebuilding, even though the raw value stays available as `model[:key]`. Call `dup` on `to_h` before modifying it, because that hash is the model's live storage.

**Is a bug report enough to write "the API rejects X" in an error message?**
It is not, and neither is a third-party page. Claims like that one, or "model Y requires Z", in doc comments, error messages and PR text are verified against the official Claude API docs.